**Answered No in the Console: what happens next?**

*The Claude Console asked about our end users while I had Enterprise Frontier Safeguards selected, and I picked No. We had no approved profile before. Do I now have to build a user profile by hand, and where's its ID?*

There's nothing to build by hand. On Claude Platform, answering **No** with Enterprise Frontier Safeguards (EFS) selected creates or selects the user profile for your whole application, and that profile is marked as non-promptable. Open the Console's **User profiles** page and copy the ID from there. Then wait for Anthropic to approve the profile. This single-profile path also requires that you hold the key and bucket, and your Anthropic account team can help you follow up on the approval.